The OpusClip plugin for Claude lets users organize short video clips into collections, and five of its tools deal with them. They are `opusclip_create_collection`, `opusclip_list_collections`, `opusclip_list_clips_in_collection`, `opusclip_add_clip_to_collection` and `opusclip_export_collection`. All five are shown on OpusClip's tool list in the Claude marketplace.